**Refusals and fallback troubleshooting: platform status**

Refusals and fallback troubleshooting for Claude, which covers empty responses, repeated refusals, and refusals that no fallback retried, lists these platforms, each with stable status:

* Claude API
* Amazon Bedrock
* Amazon Bedrock (bedrock-runtime)
* Claude Platform on AWS
* Claude Models on Google Cloud (Anthropic managed)
* Claude Models on Google Cloud (Google managed)
* Microsoft Foundry